A library's catalog-cleanup agent runs on Managed Agents and works through thousands of records in one session. Its builder, expecting the history to overflow, has blocked out an afternoon to find and enable whatever setting shortens it.

There is no such step to take. Compaction, which replaces older context with a summary, is always on in Managed Agents: it compacts the session's conversation history so that it fits the context window, with no opt-in. The Messages API differs. There, threshold compaction is a beta feature that a request must ask for by adding a `compact_20260112` edit to `context_management.edits` and sending the `compact-2026-01-12` header, and it starts at 150,000 input tokens by default. Those settings would matter only if the cleanup job were rebuilt on direct Messages API calls.